**Showing a remote approver the actual arguments**

To let a remote user see the Bash command Claude wants to run, or the path and content of a Write, a Claude Code channel server can display the tool's arguments from the permission request. They come as display text shaped like JSON, with a key for each top-level field. What appears in the outgoing prompt is up to the server, so a bridge limited to a single line may leave them out. The field is `input_preview`. Channels, MCP servers that connect a session to outside systems, are a research preview feature.